After code is written, `code-reviewer` may run. Once docs are added, `comment-analyzer` may be used, and new types may lead to `type-design-analyzer`. Before a pull request is created, several agents may come into play as appropriate. In each case Claude may choose the agent proactively from the context of the work. This pattern, termed proactive review, is what the README of Anthropic's PR Review Toolkit plugin says Claude may do with the plugin's agents.